Nothing in Filevine can be changed when a user asks Claude about a matter's documents through the connector for Filevine's legal AI assistant. Questions go in and answers grounded in the documents come back, while the contents of Filevine stay as they were. The reason is that this connector, the LOIS connector listed in the Claude marketplace, is read only.